**The Linked billing link sequence in three steps**

Linked billing (Claude Platform OAuth, beta) connects a customer's Claude organization to a user profile, your organization's record for that customer.

1. Your back end creates the profile once and stores its ID.
2. On the customer's click, your back end sends a pushed authorization request to `auth.claude.com` and redirects the browser to the approval page. The person signs in, selects the organization and approves.
3. `auth.claude.com` redirects back with a code. Your back end checks `state` and `iss`, exchanges the code, and stores the connection ID and OAuth tokens that it receives.